The logs from a parking-garage pricing agent looked uneven. Built on Claude Opus 5.6 with the Messages API and `display` set to `"summarized"`, it showed reasoning after the occupancy lookup but none after the lookup that merely returned the garage's ID. The developer filed it as a bug.

This pattern is normal. Interleaved thinking, meaning reasoning that takes place between tool calls, is part of adaptive thinking, so Claude determines which results need more thought. When the next call is obvious, Claude Opus 5.6 and the other models that interleave through adaptive thinking often skip the thinking and make the call directly.

The practical fix is in the log parser: it should not expect a thinking block at the start of every response. If the skipped reasoning ever leads to hasty choices, the developer can raise effort or ask for reflection in the system prompt.